**Q: Solo developer, standard Claude API account. Can Anthropic send me an invoice, or is it card only?**

For a standard Claude API account, the accepted method is a major credit card. Invoicing, along with other payment methods, is something enterprise customers can arrange. As an individual on a standard account, you'd pay by card through the Billing page in the Claude Console (`platform.claude.com/spending/billing`), which is where you both manage payment methods and buy credits. The smallest credit purchase is $5 USD, and all payments are in USD. Should your project grow into an enterprise customer, sales@anthropic.com is the address for discussing enterprise pricing options.